Longer, costlier sessions are the trade for getting Claude Sonnet 5.5 to finish more of an agentic coding task at `low` or `medium` effort. A developer who accepts that trade and wants to leave effort where it is keeps any existing rules about risky or irreversible actions in the system prompt, since nothing here replaces them, and adds this instruction:

```text
Keep working until everything the user asked for is done, and only stop to ask when you can't go on without the user or before a risky step.

When the work the user asked for is done and checked, stop and report. Don't add features, tests, files, docs, or refactors that weren't asked for. If you think one would help, mention it at the end instead of doing it.
```